Sales proposals, live chat, retention and onboarding for software as a service (SaaS) are four of the subjects that one Poptin plugin lets users explore. Eight more complete the list: ecommerce conversion rate optimization (CRO), email automation, lead generation, positioning, growth hacks, social media, content strategy and search engine optimization (SEO). The plugin with this range is Marketing Brain - SaaS, eCommerce & Sales, listed in the Claude marketplace on claude.com.